# First-Week Checklist for a New Claude Platform Organization Admin

Use this list to get oriented after receiving the organization admin role on Claude Platform.

**1. Learn what a workspace is for.** Workspaces partition API usage inside one organization. Projects, environments, or teams stay apart, while billing and administration remain central. An organization may have up to 1,000 workspaces by default, and neither archived workspaces nor the default workspace count toward that figure.

**2. Find the workspace you already have.** Every organization comes with a default workspace. You cannot delete it, archive it, or give it another name; the Update Workspace operation accepts its ID but rejects a new name. It also has no member list to edit, because a person's organization role decides their access to it.

**3. Decide what each new workspace needs.** A workspace that you create can be assigned four things: members, service accounts, Developer API keys, and resource limits.

**4. Add only the people who need adding.** As an organization admin, you hold Workspace Admin in all workspaces automatically. Organization billing members hold Workspace Billing in all of them the same way. Organization users and organization developers inherit nothing in the additional workspaces and must be added explicitly to each one.

**5. Expect one workspace that nobody created by hand.** The first time a member signs in to Claude Code with a Claude Console account, Anthropic sets up a workspace called **Claude Code** and adds that member. Later members join the same way when they sign in. Claude Code mints a per-user API key there at sign-in, and the Console does not let you create keys in that workspace manually.